**Webflow and Claude: how the platform and the model work together**

Webflow appears on the Claude Marketplace under the label "Agentic Web Marketing Platform" and is described there as powered by Claude. Its purpose is to build, manage, and optimize digital experiences and high-performing websites. The built-in tools address four kinds of user: marketers, designers, developers, and agents. Because agents are counted alongside people, the platform provides both a way for an agent to act on a site and a way to govern what it does there.

Access comes through Webflow's MCP server, the component that lets Claude work directly in a user's Webflow site. Webflow's marketplace listing says that this connection allows users to build, manage, and optimize sites "with context, control, and governance." The MCP server sits beside Webflow's flexible visual development tools, and the listing presents the pair as a way to launch website experiences faster.

Governance comes through a group of features called agent controls. A team can set four things:

- roles
- approvals
- page branches
- staging

These settings concern changes made by people as well as changes made by agents. According to the listing, they keep updates from humans and agents on-brand, and every change can be traced in the audit log. A team that connects Claude to its Webflow site therefore has one set of controls and one record of changes covering both kinds of contributor.